# FAQ: who can use `!fast` and `!scheduled` in Claude Tag

Claude Tag, Claude's Slack integration, applies access conditions to its commands. These answers cover `!fast`, which toggles fast mode (faster output at a higher cost per token), and `!scheduled`, which lists a channel's routines, meaning its scheduled jobs, watched channels, and other standing work.

**Who enables fast mode for an organization?**
An Owner. Until one allows it, `@Claude !fast` returns `Fast mode isn't turned on for this organization. An organization owner can turn it on.`

**What if the reply mentions compliance?**
`Fast mode can't be changed for organizations with restricted compliance settings.` tells you that your organization's compliance settings don't permit fast mode. Work proceeds at standard speed.

**Can anyone in a channel change fast mode?**
No. The reply `Only a workspace member who can use Claude here can change fast mode.` means the command has to come from a full member of the workspace who is able to message Claude in that channel. Ask such a person to run it.

**How do I tell whether the limit is my session or the whole channel?**
After `Fast mode isn't available for this session.`, repeat the command in a new thread. Getting the same words again shows that fast mode is unavailable in the channel.

**Can I view routines for a channel other than the current one?**
Yes, when you belong to that channel and it is part of your organization. Add its mention or ID:

```text
@Claude !scheduled #other-channel
```

Only you see the reply, so people in the channel where you asked aren't shown the other channel's routines.